**The `customer-support/` breakout**

`customer-support/` is one of the agent-building exercises, called breakouts, in Anthropic's Agent SDK workshop (`anthropics/agent-sdk-workshop`). In it you combine pre-built tools and sub-agents into an agent for three jobs: ticket triage, responses grounded in a knowledge base (KB) and escalation judgment. The breakout fits participants who work on support, customer experience (CX) or customer-facing products.